**Identifying the client software on an MCP request**

A name and a version are the least that a Model Context Protocol (MCP) client must report about itself under SEP-2575 (Final, created 2025-06-18). Those two values, `name` and `version`, are what the `Implementation` schema requires, and the schema's remaining fields can be skipped. The client sends this object with each request, inside `_meta`, under a mandatory key:

```ts
"io.modelcontextprotocol/clientInfo": Implementation;
```

Because the proposal is kept as a historical record, verify the field against the current specification.